**Q: Our connection drops halfway through big Google Drive uploads. How do I continue instead of starting over?**

Use a resumable upload. The Google Drive API v3 reference in the google-drive-api skill (Anthropic's claude-tag-plugins repository) describes three steps.

First, send `POST ?uploadType=resumable` to `https://www.googleapis.com/upload/drive/v3/files` with the metadata JSON and the `X-Upload-Content-Type` and `X-Upload-Content-Length` headers. The response's `Location` header is the session URI.

Second, `PUT` the content to that session URI, either in one go or in chunks whose sizes are multiples of 256 KiB, using `Content-Range`.

Third, after an interruption, query progress with a `PUT` carrying the header below, where `<total>` is the file's total size, and then resume:

```
Content-Range: bytes */<total>
```